Before approving a web plugin for his team, an IT administrator at a logistics firm wants an inventory of what gets installed with it. A one-line description is not enough for his records.

The TinyFish plugin for Claude, listed in the Claude marketplace, includes eight components. Two concern the tool itself: `doctor` diagnoses and repairs the setup, and `feedback` files reports about TinyFish. Six concern web work: `tinyfish-authenticated` handles sites the user is logged into, `tinyfish-automation` acts on websites in a live cloud browser, `tinyfish-browser` gives control of a remote Chrome session from code, `tinyfish-monitor` watches pages and topics over time, `tinyfish-research` searches and reads pages, and `tinyfish-web` picks the right TinyFish tool for a task. Those eight names are the complete list for his inventory.